**Displaying Managed Agents costs in dollars**

Printing a Claude Managed Agents cost as dollars in Python takes one conversion: turn the `amount` string into a `Decimal`, divide by 100, and format to two places. One routine works for all cost values because the API (beta header `managed-agents-2026-04-01`) returns each as an integer string of cents, matching the format of the budget amount.

```python
from decimal import Decimal

s = client.beta.sessions.retrieve(session.id, betas=["managed-agents-2026-04-01"])
money = s.usage.list_cost
print(f"${Decimal(money.amount) / 100:.2f}")
```

Here `session` is an existing session, the SDK is `anthropic>=0.121.0`, and the field being converted is `usage.list_cost`.